A developer writing a code-review agent wants follow-up requests to be as small as possible. Having learned that the server can remember the conversation, he wonders which settings to strip from the second request onward.

On a message thread, the Claude Messages API beta that stores a conversation for a short time, the hand-written pattern drops `system` and `tools` from continue requests and sends only new messages. It repeats the fixed fields of the create request with the same values: `model`, `max_tokens` and the top-level `cache_control`. If the create request used `claude-opus-5-6`, 16000 tokens and ephemeral caching, the Python continue request is:

```python
reply = client.beta.messages.create(
    model="claude-opus-5-6", max_tokens=16000, cache_control={"type": "ephemeral"},
    messages=new_messages,
    thread={"type": "continue", "previous_message_id": previous_id},
    betas=["message-threads-2026-08-12"],
)
```

The `cache_control` field matters because threads cache nothing for you. A continue request that includes `system` or `tools` gets a 400.